**Q: After bumping the Anthropic Python SDK, my telemetry destination health check broke, even though I'm still calling the methods under `beta`. Shouldn't those return the beta format?**

Not in the upgraded versions. The telemetry destination methods under `beta` still exist in the upgraded SDK and CLI, but they no longer send the `anthropic-beta: telemetry-destinations-2026-08-11` header. Without that header the Claude API returns only the new field names, so your check must read `delivery_health.traces.last_error` where it used to read `delivery_health.last_error`.

Finish the migration by moving the calls out of `beta`. In Python, creating a destination (an OTLP endpoint that receives the API's OpenTelemetry spans) looks like this, using admin credentials:

```python
client = anthropic.Anthropic()

destination = client.organization.telemetry_destinations.create(
    endpoint_url="https://gateway.example.com/otlp",
    headers={"authorization": "Bearer YOUR_OBSERVABILITY_API_KEY"},
    traces={"content_mode": "metadata_only"},
    workspaces={"type": "all"},
)
```